**Decision guide: where to turn when Claude stops working for your business**

Anthropic provides support in writing, through the support messenger and email, and offers no phone support. During a business-critical outage, the route to take depends on your plan and your role.

**You want to see platform status.** Check Anthropic's status page. Platform status for Claude is always available there.

**You are an organization owner or admin on a qualifying Claude Enterprise plan.** Open the support messenger, where you have prioritized options. This faster path has two conditions: the Enterprise plan must qualify, and you must be an owner or admin of the organization.

**You are an Enterprise member without one of those roles.** Fin, Anthropic's AI support bot, handles your conversation. A designated support contact, meaning a member whom a Primary Owner or Owner has allowed to reach human support, gets the option to wait for a human. Other members ask a Primary Owner, Owner or designated support contact to reach out on their behalf.

**You are a Team plan non-owner or a Console non-Admin.** Human specialist support isn't directly available for your seat type. If Fin can't resolve the problem, your Primary Owner, Owner or Console Admin can escalate for you.

**You are close to a limit and hesitate to start a chat.** Talking with Fin does not count against Claude usage limits or spend limits, so limits are no reason to hold back.

In the Claude apps, open the messenger by clicking your initials or name in the lower left corner, selecting "Help," and then "Get help."